# Results report: what Solve Intelligence and its customers say about Claude

Solve Intelligence builds patent software on Claude. Anthropic's case study of the company records two kinds of testimony, one from customers and one from the company itself.

**From customers: efficiency.** The average efficiency gain that customers reported is around 60% across patent workflows. Some reported more than 90%. These are customer-reported figures, and they vary with the workflow and with the way each team uses the platform. Firms directed the extra capacity to three ends: higher matter volume, faster turnaround and more time with clients.

**From customers: quality.** Drafting in the product becomes a conversation with its Claude-based assistant. Customers reported better translations and fewer miscommunications, and said that drafts are often stronger, because the assistant draws on a much richer body of context.

**From the company: model performance.** Angel Wang, Partnerships Lead at Solve Intelligence, commented on Claude without naming a model version. In Wang's words, Claude "has consistently performed well across multiple tasks, particularly on long-context, reasoning-heavy requirements." Wang added that the company finds it tends to be appropriately measured. It is not inclined, in the company's experience, to overconfidence or to promises it cannot substantiate, and Wang called this important when building trust in high-stakes patent work.

**From the company: overall judgment.** Wang tied the need for trust to the nature of the field: "There is zero margin for error in the patent world, so we need to have extremely high trust in Claude to perform. And Claude delivers."